**Q: The tag key definitely exists in our organization, I can see it, yet the Claude API keeps telling me `unknown_tag_key`. What could cause that?**

Check the spelling and the capitalization. The project tag error `unknown_tag_key` (HTTP status 400) means a key in `tags` does not exactly match the name of one of the organization's tag keys, and the match is case-sensitive. A name that differs only in an upper-case or lower-case letter counts as unknown. You can compare against your organization's keys with the Claude API's beta List Project Tag Keys endpoint:

```
GET /v1/organizations/apps/project_tag_keys
```

The error's `details` object is `BetaUnknownTagKeyErrorDetails`, carrying `error_code: "unknown_tag_key"`.